**Which volume belongs to which session? I run self-hosted Claude Managed Agents on Compose in staging and Kubernetes in production.**

The naming differs between your two deployments. On Docker Compose, a session's `/workspace` volume is called `<project>-ws-<session-id>`, so you can work out the name from the project name and the session's ID. On Kubernetes, it's called `workspace-<sandbox-name>`, which uses the name of the sandbox instead of the session ID.

```text
Docker Compose:  <project>-ws-<session-id>
Kubernetes:      workspace-<sandbox-name>
```

You'll need this name when you save a session's files by mounting its volume, for example before you archive the session or unpause its agent. Mount it read-only, and copy the contents with `tar` or another tool that doesn't follow symbolic links.